**Docker Compose MCP tunnel upgrade: what changes in `.env`?**

Two variables matter for a Claude Enterprise MCP tunnel on Docker Compose: `PROXY_IMAGE` and `TUNNEL_CLIENT_IMAGE`. Decide each one separately. If you rebuilt that image on the new release (to include a forward proxy's CA) and already pinned its digest, keep it as it is. For any other image, set the new release's digest. Use only digests that you verified with cosign or built yourself, because the daily renewal also runs whatever image `PROXY_IMAGE` names. Make these edits only after the release has passed verification.